**`claude-button.html`**

`claude-button.html` is the name on the snippet that carries the Claude button's styles for Claude Platform OAuth (beta). Its content is one `<style>` block, which serves both the sign-in and the Linked billing button and goes in the page's `<head>`:

```html
<head>
  <style>
    /* .claude-button rules */
  </style>
</head>
```

There is one exception to that placement. When the site's Content Security Policy doesn't allow inline styles, the block's rules are copied into the site's style sheet instead.